**Environment variables, parameters and skips in Python SDK tests**

Setting an environment variable, running one test over several parameters and skipping a test on a condition are jobs for pytest's own tools in the Anthropic SDK for Python. The contributor guide CLAUDE.md in anthropics/anthropic-sdk-python tells test authors to use those tools. It names one for each job: `monkeypatch.setenv` for the environment variable, `pytest.mark.parametrize` for the parameters, and `pytest.mark.skipif` for the conditional skip.